**Sensitivity labels in the Compliance API**

Microsoft Purview Information Protection lets an organization classify its files with sensitivity labels, also called MIP labels. Confidential is a typical example. When a member of a Claude Enterprise organization uploads a Word, Excel, PowerPoint, or PDF file to a chat or a project, Anthropic's Compliance API can report the labels that the file carried at upload. Anthropic reads them out of the file itself, so nothing has to be configured in Microsoft Purview.

The feature is in beta for Claude Enterprise organizations, and there is nothing to turn on. Not every organization receives labels: those on a HIPAA-ready Enterprise plan and those with zero data retention are among the exceptions.

Labels can appear in three places:

1. The Get file metadata response, for files in chats.
2. The `files` entries on messages returned by Get chat messages.
3. Three upload activities in the Activity Feed: `claude_file_uploaded`, `claude_project_file_uploaded`, and `claude_project_document_uploaded`.

Each place can carry a field named `purview_sensitivity_labels`. Its `type` says whether Anthropic read the labels, and its `labels` array holds the ones that were found:

```json
{
  "purview_sensitivity_labels": {
    "type": "found",
    "labels": [
      {
        "label_id": "1e5447a7-0548-4856-b1af-4c253c3ad016",
        "entra_tenant_id": "f44a5b26-9898-45b5-9cf1-e62a1a758d3c",
        "set_at": "2026-09-30T14:02:11Z",
        "has_protection": false
      }
    ]
  }
}
```

This field is a record of what a file was labeled when it arrived. Deciding whether an upload is permitted is the job of a different feature: label checks in Inference hooks allow or deny uploads by label.